Cutting spend on a Claude Managed Agents application can miss its target if the tokens are being consumed by agents that the application code never starts directly. Those agents may be launched by a workflow the agent authored itself. The correct order is to look at that workflow first and only afterward edit the agent or the surrounding code, keeping in mind that looking at it costs a paid model call. This check applies whenever the agent starts runs through Managed Agents dynamic workflows.